What does a plain Python lookup need before an agent can call it? A developer at a phone case retailer has one that takes an order number and returns a line of status text from the fulfillment system.

For a Claude Managed Agents (beta) self-hosted sandbox worker, the Python SDK form is an async function decorated with `@beta_async_tool`, imported from `anthropic`, with a docstring that describes the lookup:

```python
from anthropic import beta_async_tool

@beta_async_tool
async def get_order_status(order_id: str) -> str:
    """Look up an order in the internal fulfillment system by order ID."""
    return f"Order {order_id}: shipped"
```

This implements a custom tool, one that your code runs. The body executes on the worker host and can call anything the sandbox can reach, so the fixed return line can give way to a real fulfillment query. Register the function through the `tools` factory of `EnvironmentWorker`, and declare a `custom` tool with that name on the agent.